**`credential_host_unreachable_error` (Claude Managed Agents, beta)**

`credential_host_unreachable_error` is an error type carried by `session.error` events in the Claude API's beta Managed Agents sessions. It signals a mismatch: an `environment_variable` credential lists a host in `auth.networking.allowed_hosts` that the environment's network policy does not permit. The error object has these fields besides `type`:

- `credential_id`: ID of the affected credential
- `vault_id`: ID of the vault that contains the credential
- `message`: a human-readable description
- `retry_status`: what the client should do next